**Our audit code matches every event we send against the session's event list. Will an interrupt to a budget-paused Claude Managed Agents session be recorded there?**

It won't. When a session is paused at its budget, meaning all of its threads are paused at the spend cap, a `user.interrupt` is accepted and then ignored. The request doesn't fail, yet the event does not appear in the event list and it changes nothing about the session. Your matching logic should allow for that missing entry instead of flagging it or resending the interrupt.

An interrupt can't get the session moving again either. To continue the paused work, raise the budget above the cost already consumed or remove the budget, remembering that removal can't be undone.